**Q: Building on Managed Agents for the first time. One session only handles simple lookups, so I'd like it to run at lower effort. Do I add one of those effort-only system messages?**

No, that mechanism isn't offered there. The effort-only `system` message belongs to per-message effort, a Messages API beta (header `mid-conversation-output-config-2026-07-01`) that changes Claude's effort level partway through a conversation on select models. Managed Agents does not support per-message effort. What Managed Agents gives you is control at the session level: override the agent's model settings to set the effort for that session. For your lookup session, apply the override with the lower level. If you need the level to move between turns of one conversation through a `system` message, that requires the Messages API and a supported model.